Attaching a store is how a Claude Managed Agents session gains memory that persists after it ends, and the session's environment can rule that step out. If the session runs on a self-hosted environment, attaching a memory store is not possible on Claude Platform on AWS. The restriction concerns self-hosted sessions specifically: memory stores themselves remain available in beta through the Managed Agents API on Claude Platform on AWS.